**Worked example: clearing the demo after a build**

An operator of the riv2025-long-horizon-coding-agent-demo, Anthropic's archived re:Invent 2025 agent that builds apps from GitHub issues, has finished one run and wants a clean start.

*How the run began.* An issue received a 🚀 approval reaction. `issue-poller.yml`, a cron workflow that runs every 5 minutes, picked it up and triggered `agent-builder.yml`, which invoked the Bedrock AgentCore Runtime in AWS `us-east-1` through `invoke_agent.py`.

*What the run produced.* The agent pushed its code to the `agent-runtime` branch. That push started `deploy-preview.yml`, which deployed to S3 and CloudFront for a preview URL, and `deploy-infrastructure.yml`, which ran a CDK deploy and wrote `deploy-state` to SSM, the AWS parameter store the system uses to coordinate state.

*The cleanup.* The operator runs one command:

```bash
make reset
```

According to the repository's onboarding guide, the effects are as follows:

- The `agent-runtime` branch is deleted, both locally and on the remote.
- All open `agent-building` issues are deleted.
- Three SSM parameters are removed: `/claude-code/current-issue`, `/claude-code/session-id` and `/claude-code/infra/deploy-state`.
- The S3 buckets are emptied.
- The CloudFront caches are invalidated.

Several of these items match what the run produced: the branch the agent pushed to, the `deploy-state` value the infrastructure workflow wrote, and the S3 and CloudFront content behind the preview. The guide calls `agent-runtime` ephemeral and advises keeping nothing of value on it, since the reset removes it in both places.